**`details.content` set to `null` in a message read response**

`details.content` is `null` in a Safety Cases API message read response when Anthropic can't return the flagged message's text, and `details.model` can be `null` as well. The reason is in `details.content_unavailable_reason.type`: `not_captured` means no copy was stored, while `stored_copy_unavailable` means Anthropic can't return the stored copy. A partial response, showing only these fields:

```json
{
  "details": {
    "content": null,
    "model": null,
    "content_unavailable_reason": { "type": "not_captured" }
  }
}
```